An administrator searching CloudTrail for workspace changes on Claude Platform on AWS should look among Management events, because workspace actions are organization-scoped control-plane operations. Reads are classified the same way. Under `/v1/organizations/workspaces`, creation by `POST` is the IAM action `CreateWorkspace`, listing by `GET` is `ListWorkspaces`, `GET /{id}` is `GetWorkspace`, `POST /{id}` is `UpdateWorkspace`, and `POST /{id}/archive` is `ArchiveWorkspace`. In a policy, each name takes the prefix `aws-external-anthropic`.